**Our team runs a few Managed Agents agents: one researches topics online, another takes whatever requests come in. Which ones should get the web tools?**

Give them to the researcher only. In Claude Managed Agents, set `enabled` to true on `web_fetch` or `web_search` when the job, as described, needs the web. An online research job qualifies. A general-purpose or open-ended agent, like your catch-all one, should leave both off; if you are building it for someone else, tell them how to switch the tools on. In the Go SDK the switch is the `Enabled` field of each tool's entry in the agent toolset's `Configs`:

```go
// Job needs the web
{OfWebSearch: &anthropic.BetaManagedAgentsWebSearchToolConfigParams{Enabled: anthropic.Bool(true)}},

// Open-ended job
{OfWebSearch: &anthropic.BetaManagedAgentsWebSearchToolConfigParams{Enabled: anthropic.Bool(false)}},
```

`OfWebFetch` follows the same pattern.